**Zoom Cobrowse SDK secret: server only, correct?**

Correct. The Cobrowse SDK reference in the Zoom plugin for Claude (`partner-built/zoom-plugin` in the `anthropics/knowledge-work-plugins` repository) states it in one line: "Keep `ZOOM_SDK_SECRET` server-side."

`ZOOM_SDK_SECRET` is the required `.env` key used for SDK auth signing. Its value comes from the Zoom Marketplace, under the App Credentials of the Cobrowse/Contact Center SDK app. If an integration has both a server and a client such as a web page, set the secret in the server's environment and leave it out of client code. The other required key, `ZOOM_SDK_KEY`, has a different purpose, which is SDK identity.